The product lead for a browser-based coding workspace sketched four buttons: "Fix," "Tidy," "Explain" and "Cover." Her developer worried that each one would need a separate way for Claude to reach the project's files.

One feature serves all four: the text editor tool, named `str_replace_based_edit_tool`, given to a supported model such as `claude-opus-5-6` through the Messages API. "Fix" is code debugging, where Claude identifies and repairs bugs ranging from syntax errors to logic issues. "Tidy" is refactoring, which improves structure, readability and performance through targeted edits. "Explain" is documentation generation: docstrings, comments or README files added to the code base. "Cover" is test creation, with unit tests written from Claude's analysis of the implementation.

Each button sends the same tool definition (type `text_editor_20250728`) with a different user prompt, and the workspace's code executes the file commands that Claude requests.